**Already using the bash tool on the Claude API for running tests. Is there a companion tool that suits changing the code itself?**

The text editor tool is a good partner. It lets Claude view and modify text files to debug, fix and improve code. The two tools split the work: Claude edits a file with the text editor tool, then uses the bash tool to request the command that runs it.

In your testing setup, Claude could change a Python file through the text editor tool and follow up with a bash `tool_use` block for `pytest && coverage report`. Your application executes that command in its bash session and returns the output as a `tool_result`.